Felicia Curcuru, co-founder and CEO of Binti, explained the limits of the AI in her company's Claude-powered child welfare product. In Anthropic's customer case study she said: "The AI accurately captures what families say and places it in the right form fields, but it never makes judgments about whether a family is suitable." She described its purpose as supporting social workers, not making decisions on their behalf.